The Daloopa Connector is one of the financial data integrations available in Claude for Financial Services. It provides financial data from 3,500+ public companies. That data includes SEC filings, financial statements and operational KPIs (key performance indicators). Because Connectors link Claude directly to a data provider, Daloopa's figures can be pulled into an analysis without a change of platform.